"Max three offers. Never repeat an offer the owner declined this session." These two rules govern the follow-up suggestions made once a month-end run finishes. The three consist of the single most relevant next step plus up to two more, and they follow a one-line statement that the month is closed, the forecast is refreshed and the packet is published. The instruction is written into close-month, a skill in Anthropic's Small Business plugin.